**Q: Before we scale up a search-heavy feature on the Claude API, can I check our ceiling ahead of time?**

Yes. Open the Rate limits page in the Claude Console at https://platform.claude.com/spending/rate-limits, which shows your organization's web search rate limit. If that number is too low for your plans, contact sales from the same page to request a higher limit.

Knowing the limit early helps in two places. The Message Batches API throttles web search requests per organization, so big batches with many searches might finish more slowly. And when a search exceeds the rate limit, the Claude API still returns a 200 response, with a `web_search_tool_result_error` whose `error_code` is `too_many_requests` in the response body.